**Q: A teammate says Priority Tier means our Claude API calls have 100% uptime. True?**

No. The number attached to Priority Tier is 99.5 percent uptime, and it is a target, backed by prioritized computational resources. The Claude API puts Priority Tier requests ahead of all other requests, which helps minimize "server overloaded" errors even at peak times. Minimizing those errors is different from eliminating them, so your application still needs to handle failures.

By comparison, the standard tier, which is the default, runs with best-effort availability. Priority Tier is open only to organizations holding an existing capacity commitment, since service tiers are legacy and commitments can no longer be bought.